**Reference card: the `task_budget` object (Claude Platform, beta)**

**Purpose.** The object tells Claude how many tokens it has for a long agentic task so that it can self-regulate. The allowance is advisory.

**Unit covered.** The budget applies to one agentic turn, which is also called an agentic loop. A turn is everything Claude does in reply to a single user message that carries no tool results, and it may take several API requests.

**What spends the budget.** Thinking, tool calls, tool results and output all count.

**Placement.** The object goes inside `output_config`, and the request includes the beta header `task-budgets-2026-03-13`.

```json
{ "output_config": { "task_budget": { "type": "tokens", "total": 64000 } } }
```

**Fields**

- `type` is always `"tokens"`.
- `total` gives the tokens available across the agentic loop.
- `remaining` is optional. It holds the remainder carried over from a prior request and takes the value of `total` if omitted. You can use it to pass your own figure forward when carrying a budget across compaction.

**Warning.** Decrementing `remaining` while also resending the full history under-reports the budget, and any supported model below then finishes earlier than the budget actually allows.

**Models, by family**

- Opus: claude-opus-4-7, claude-opus-4-8, claude-opus-5, claude-opus-5-5, claude-opus-5-6
- Sonnet: claude-sonnet-5-5, claude-sonnet-5-6
- Haiku: claude-haiku-5-5
- Fable: claude-fable-5, claude-fable-5-1, claude-fable-5-2
- Mythos: claude-mythos-preview, claude-mythos-5, claude-mythos-5-1, claude-mythos-5-2

**Platforms.** The feature has beta status on all five: Claude API, Claude Platform on AWS, Claude Models on Google Cloud (Anthropic managed), Claude Models on Google Cloud (Google managed) and Microsoft Foundry.